While reviewing a diff that trims unused access from a research agent, Priya sees two rules removed but only one new line in the list of withdrawn destinations. She is using the openshell-policy reference from `anthropics/claude-quickstarts`, where shrink proposes removing grants that Claude Managed Agents sessions stopped using and promote proposes adding ones they used.

Shrink adds a line to the profile's `revoked.txt`, in the same diff, for each destination it removes. The missing line has an explanation: when two rules reach one destination and only one of them goes, nothing is listed, because the destination itself stays reachable. Promote will then offer the removed rule again.

One more behaviour affects anyone editing that file. The match in `revoked.txt` is on the text, so a wildcard host written there does not match the hosts under it.